A tool call in a Claude Managed Agents session can stop and wait for your approval. This happens under the `always_ask` permission policy, and also under the `auto` policy when it reaches no determination, so an agent set to `auto` still needs a client that handles pauses. In the TypeScript event stream, the paused call shows up as an `agent.tool_use` or `agent.mcp_tool_use` event whose `evaluated_permission` is `"ask"`.

```typescript
if (
  (event.type === "agent.tool_use" || event.type === "agent.mcp_tool_use") &&
  event.evaluated_permission === "ask"
) {
  // the call is waiting for the client's decision
}
```